# Pull request notes: preparing a desktop agent for Claude Opus 5.6

**Why.** Our agent drives a desktop through Claude's computer use tool, version `computer_20251124` (beta). That version, like `computer_20250124`, keeps working unchanged on the models listed for it. Claude Opus 5.6 accepts the `computer_toolset_20260801` toolset and not our version, so the upgrade has to land before the model switch. The migration changes are meant to be made together, so the request edits below ship with the agent loop edits.

**Beta header removed.** Requests no longer send `anthropic-beta: computer-use-2025-11-24`. The Python service drops `betas` and calls the Messages API through the standard client in place of the beta namespace. Other SDKs drop the equivalent: `Betas` in C# and Go, `.addBeta()` in Java, `.add_beta()` in Rust. A `computer_20250124` integration would drop `computer-use-2025-01-24` in the same way.

**Tool entry reduced.** The toolset rejects `name`, `display_width_px`, `display_height_px`, `display_number` and `enable_zoom`, so the entry is now:

```json
{"type": "computer_toolset_20260801"}
```

**`defer_loading` relocated.** The option moved from the entry into `configs`, the object that holds settings for individual member tools such as `zoom`. Reviewers should confirm that every enabled member has the same value. Other options that toolset entries don't support must be removed as well.

**Streaming header replaced.** Sending `fine-grained-tool-streaming-2025-05-14` alongside the toolset returns a 400 error. The header is gone, and each user-defined tool that needs fine-grained streaming now sets `eager_input_streaming: true`. Please check this list closely, because a tool missing the field loses fine-grained streaming and no error reports it.